The scvi-tools skill of Anthropic's Bio-Research plugin carries a description that lists its triggers, meaning the terms whose mention signals that the skill applies. Nine of them name models or methods: scVI, scANVI, totalVI, PeakVI, MultiVI, DestVI, veloVI, sysVI and scArches. The remainder are broader terms: variational autoencoder, VAE, batch correction, data integration, multi-modal, CITE-seq, multiome, reference mapping and latent space.